The m5-onboard skill in Anthropic's cwc-makers plugin requires Python but not `git`. When `git --version` fails, the plugin's `/maker-setup` command falls back to downloading the GitHub tarball with `curl` and `tar`, both pre-installed on macOS, Linux and Windows 10+. Python has to exist before the skill can do anything. The skill tells Claude to detect it before any `scripts/*.py` invocation by running one of these:

```bash
python3 --version
python --version
```

If detection fails, the skill has Claude install Python with the host's native package manager first.